**How should a test point at elements and pause for them, according to Anthropic's webapp-testing skill?**

The best practices in the webapp-testing skill (anthropics/skills repository) address both. For pointing at elements, they recommend descriptive Playwright selectors: `text=`, `role=`, CSS selectors or IDs. For pausing, they recommend adding appropriate waits with `page.wait_for_selector()` or `page.wait_for_timeout()`.

Those two waits sit alongside another one that the skill asks for on dynamic apps: `page.wait_for_load_state('networkidle')`, called before the DOM is inspected. With a dynamic app whose server is already running, the selectors are meant to be identified from the rendered state of the page and then used to execute actions.